After updating his company's Claude Code self-hosted runner, Malik finds that the runner's built-in way of calling GitHub's API is no longer available in sessions. His settings contain rules that restrict Claude's GitHub tools by naming them.

Those rules explain it. Claude Code 2.1.328 (November 19, 2026) changed the self-hosted runner's built-in `gh api` to be off by default where settings guard Claude's GitHub tools by name. The changed default is tied to that condition, and Malik's configuration meets it.

If he wants the built-in `gh api` back, he turns it on with this runner option:

```
--use-anthropic-gh true
```

If he is content for it to stay unavailable alongside his named GitHub tool rules, he leaves the option out and the default keeps it off.